**The `anthropic_beta_bedrock_agents` data source in the Anthropic Terraform provider**

The Anthropic Terraform provider, developed in the GitHub repository anthropics/terraform-provider-anthropic, manages an Anthropic organization and its Claude Managed Agents resources as code. It is in public beta, and Anthropic warns that continued development may bring breaking changes that require configuration updates. Among its data sources, which are the Terraform blocks that read existing objects, is `anthropic_beta_bedrock_agents`. It returns a list of agents in a read-only attribute named `items`.

Nothing has to be supplied to use it. The data source accepts five arguments, `betas`, `created_at_gte`, `created_at_lte`, `include_archived` and `max_items`, and every one of them is optional, so an empty block is enough:

```hcl
data "anthropic_beta_bedrock_agents" "all" {}
```

Each element of `items` describes one agent through eight read-only attributes. Two of them label the agent: `id` is its unique identifier and `name` is its human-readable name. Three record times: `created_at`, `updated_at` and `archived_at`. The remaining three are `version`, `model` and `resource_arn`.

The `model` attribute is a nested object and tells you which model the agent uses. A list returns only the model's `id`, a string, so the value sits at `model.id` within the item.

The `resource_arn` attribute is a string that holds the ARN of the agent itself. It is not the ARN of an IAM role. The value never changes, but it is not always present: an agent that was created without an ARN has null in this attribute.